The model picker in Claude's voice mode lets a user change models in the middle of a conversation. With the July 23, 2026 update, voice mode runs on Claude Opus, Claude Sonnet and Claude Haiku, though the Free plan includes Haiku only. Whichever model is selected, voice mode uses the fastest version of it, which Anthropic says is so that the conversation runs smoothly.